Code Review, the Team and Enterprise feature in which Claude reviews GitHub pull requests, has restrictions tied to data retention and encryption. It isn't available to organizations that have Zero Data Retention enabled or that have the HIPAA configuration applied. It isn't covered under Anthropic's Business Associate Agreement (BAA). It also isn't yet available for organizations that use customer-managed encryption keys (CMEK).